The three values of `evaluated_permission` each map to one action for an application that executes custom tools in Claude Managed Agents (beta). The application reads the value before it runs anything:

- `allow`: run the tool and send the result.
- `ask`: approve or deny the call first, and run the tool only after approving it.
- `deny`: skip the call.

A fourth case sits outside these values. A call that closed before the application ran it, such as after an interrupt, is skipped as well.